A bank's technology buyer is wary of paying a vendor to learn the basics on his budget. He wants to know whether an outside team arrives with anything already worked out. Tribe AI, a startup that builds AI products and agents for large companies in sectors including financial services, has an answer in Anthropic's case study. CTO Pooja Brown said that when Tribe walks into a new account, it is not starting from zero. "We're already starting from 60," she said. Her reason was that Tribe brings the patterns, tooling and lessons from everything it has already built. The buyer treats "60" as Brown's own description of the head start and asks about those three things.